**Q: What shape does the Python runner give me for a turn's tool results? A list of objects, a message class, something else?**

A plain dict. In the Claude Python SDK's tool runner (beta), `runner.generate_tool_call_response()` returns the tool results for the current turn as a user message: `{"role": "user", "content": [...]}`, where `content` holds the result blocks.

Call it while iterating the runner, and only on turns where Claude asked for a tool, which you detect with `stop_reason == "tool_use"`. Confirm the value is not `None` before touching it:

```python
for message in runner:
    tool_response = None
    if message.stop_reason == "tool_use":
        tool_response = runner.generate_tool_call_response()

    if tool_response is not None:
        for block in tool_response["content"]:
            print(block["type"])
```

If you edit the dict, pass it to `runner.append_messages(message, tool_response)` so the runner does not append the original.